For a tool that compiles conference speaker bios, a developer wants the finished work graded automatically. One planned criterion reads: "Open each linked profile page and confirm the job title is current." The agent can browse, so the developer assumes the grading step can too.

On Claude Managed Agents, that step is the outcome grader, and it runs without the `web_search` and `web_fetch` tools. Enabling those tools in the agent's `agent_toolset_20260401` config, or adding hosts to `allowed_domains`, gives the grader no way to search or open a URL.

The criterion has to work without live browsing. The agent, which does have the web tools when they are enabled, can do the lookup and write the supporting text and link beside each job title. The criterion can then ask whether every bio includes that evidence, which needs no web tool.